A solo developer inherited a sailing-logbook assistant and barely knows its code. Users occasionally see a refusal, and he'd like the app to try a backup model, but finding where the Claude SDK client is built and wiring in the change looks like an evening's work.

The feature he wants is client-side fallback, beta SDK middleware that resends a refused request to the next model in a list. Claude Code can add it for him through its `/claude-api` command. He gives Claude Code this line for the project:

```text
/claude-api add client-side fallback to this project, as https://platform.claude.com/docs/en/build-with-claude/refusals-and-fallback/client-side-fallback describes
```

When reviewing the result, he looks for the two parts of the setup: the middleware added to the client with fallback models, and requests sent through the SDK's beta Messages method, which is what the middleware handles.